Agent skills and attached memory stores have the same storage arrangement in a Claude Managed Agents self-hosted sandbox (`config.type: "self_hosted"`, where tools execute in your container): Anthropic stores them. For each session, the skills and the memory store contents are copied into your sandbox. Memory moves in both directions, because changes made to it in the sandbox sync back to Anthropic. Self-hosting therefore changes where bash, file operations and code run, not where skills and memory contents are kept.